`GetWebhook` returns metadata and nothing more. On Claude Platform on AWS, a principal whose AWS IAM policy allows `aws-external-anthropic:GetWebhook` can call `GET /v1/webhooks/{id}` to read a webhook's metadata. The webhook's signing secret is absent from that response, because webhook signing secrets are write-only. Allowing this action therefore does not give the principal a way to read the secret of the webhook it fetches.